# Code Review: An mcpdo Setup Script on a Linux Host Without a Keychain

The script uses `mcpdo` from MCP Inspector v2, whose background daemon `mcpdod` holds MCP connections between commands.

```sh
export MCP_STORAGE_DIR="$HOME/inspector-data"
eval "$(mcpdo private)"
mcpdo connect   # server arguments omitted
export MCP_INSPECTOR_SECRET_KEY="$KEY"
# private mode isolates us from other jobs on this account
```

**The key is exported too late.** The daemon inherits the environment of the `mcpdo` command that spawned it and keeps those values for life, whatever the shell changes afterward. Move the `MCP_INSPECTOR_SECRET_KEY` line above `mcpdo connect`. The daemon also inherits its token in `MCP_INSPECTOR_DAEMON_TOKEN`. Its stdio servers get only the Inspector's short allowlist plus their `env:`, snapshotted from the shell that ran `mcpdo connect`.

**The order matters on this host.** Without an OS keychain, mcpdo falls back to the shared `secrets.json` file, plaintext unless a key is supplied. It never picks the memory store automatically, because its commands and daemon are separate processes, though an explicit `MCP_INSPECTOR_SECRET_STORE=memory` wins. The store warning appears once per `connect`.

**The final comment is wrong.** Private mode gives this shell its own daemon and connections in a fresh `0700` directory under `$TMPDIR/mcp-conn-<uid>/`, after checking the parent's ownership and symlinks. Another job with the same UID that learns the directory can read the token. Real isolation needs a separate user account or a container.

**`MCP_STORAGE_DIR` does not place the socket here.** The daemon directory is taken from `MCP_INSPECTOR_DAEMON_DIR`, then `MCP_STORAGE_DIR`, then `~/.mcp-inspector`, and private mode exports the first. A long `$TMPDIR` deserves attention, since socket paths beyond about 108 bytes on Linux (104 on macOS) are refused with an error naming the variable to shorten.